The remote session endpoints of the Compliance API, available to Claude Enterprise organizations, label sessions with a product identifier called `product_surface`. Claude Tag sessions started in Slack carry `claude_tag`. A project's conversation and its threads in the new projects experience carry `claude_projects`. Cowork sessions in the cloud carry `cowork_remote`, which includes sessions started on claude.ai web or mobile and cloud runs of Cowork scheduled tasks. Cowork coverage is stable; Claude Tag and new projects coverage is in beta.